The plugins list at claude.ai/customize/plugins/yours is where you manage skills that come inside a plugin in the Claude apps. A skill is a directory of instructions, scripts, and resources that Claude loads for a specific task. When a skill is part of a plugin, it turns on and off together with that plugin, and you manage it from the plugin's page. You also can't remove a skill that's part of an installed plugin.